# Questions and answers: what leaves the device when Claude Desktop on 3P is Locked down

Locked down is an example security profile, a set of configuration keys, for running Claude Desktop on third-party (3P) in air-gapped or maximally restricted environments.

**Does Anthropic get telemetry or logs from the app?**
No. Under Locked down, Anthropic receives neither, and it does not deliver updates. Log collection and update distribution belong to your team.

**Does that mean conversation content never reaches Anthropic-operated infrastructure?**
No, because it depends on the provider. On Microsoft Foundry, the Claude models behind your inference endpoint run in an Anthropic-operated service, so conversation content still arrives at Anthropic-operated infrastructure. This is equally true on the Claude API, Claude Platform on AWS, and Claude Models on Google Cloud (Anthropic managed).

**Can conversation text leave by any route other than inference?**
Windows Error Reporting is one such route. If the app stops responding or crashes on a device where Windows sends optional diagnostic data, Windows can send Microsoft a dump of the app's memory, and the dump can hold conversation text or a credential.

**How is that upload prevented?**
Exclude the app from Windows Error Reporting.

**Why does the app contact GitHub?**
Code sessions account for that connection. The app reads the status of pull requests from GitHub, and it also fetches from the repository's `origin`.

**Whose credentials does the GitHub lookup use?**
It uses the user's own `gh` sign-in.